**Plugins stop loading on one device after a marketplace move**

If plugins stop loading on a particular device after an administrator moves a plugin marketplace (a `marketplace.json` catalog of Claude plugins) to a new source, the device may have been unable to fetch that source or may have rejected it. In Claude Desktop on 3P, loading resumes when the device fetches the new source, although a plugin that a version earlier than 1.44121.0 installed may need reinstalling by the user. To learn what went wrong, read the banner on the **Plugins** page, which gives the reason.